**Where the models and the paging details sit when listing Claude models**

Parsing the list of available models from the Claude API means reading an object, not a bare array. In the body returned by the beta endpoint `GET /v1/models` (List Models), the model entries are nested under one key, `data`. Three sibling keys describe the page: two cursors holding the IDs at either end of the list, named `first_id` and `last_id`, and one boolean flag for further results, named `has_more`. Those four keys make up the top level of the response.